One proposed speed-up does not call for a full investigation of a Claude API workload. A developer who says "let's see whether streaming helps here" can have streaming tried before anything else. Should the time be spent in a part of the task that the idea can't reach, a measurement demonstrates that with a number. Responding with every step of a latency review, or redirecting the developer away from the suggestion, is the failure mode described as running the whole procedure at someone who asked one question or brought one idea.